`access_via` is an optional field on `design_project_viewed`, a retired Compliance API activity type that may still appear for past reads of Claude Design projects. It records how the viewer was authorized to open the project. The values are "owner" (the project's owner), "member_grant" (an individually invited member), "org_link" (org-wide link sharing), "trusted_service" (an authorized agent) and "design_system_reference" (an indirect read of a design system through a project that uses it).